# Questions before rolling out Claude for M365 on an LLM gateway

**Our gateway already serves Claude Code. Will the Office add-ins understand its API format?**

The Claude add-ins for Excel, PowerPoint, Word and Outlook accept the three formats that Claude Code does. Put `anthropic`, `bedrock` or `vertex` in the manifest's `gateway_api_format`; leaving it unset selects `anthropic`.

**We chose `vertex`. Is a gateway URL enough?**

No. The add-in also needs `gcp_project_id` and `gcp_region` to assemble the request path, and `gateway_url` must contain the API-version segment, as `https://litellm.example.com/vertex_ai/v1` does.

**We chose `anthropic`. Where do the available models come from?**

They come from your gateway's `GET /v1/models` response, which the add-in fetches at sign-in and on every load of the pane. Outlook may show fewer models than the gateway lists, because it offers only the ones it supports.

**Why did a pilot user get asked to type a model ID?**

With the `anthropic` format, that prompt usually appears at sign-in in two situations: the model list contains no Claude models, or the gateway refused or never answered the test requests sent to the listed models.

**Why did another user get an error with no prompt?**

Two causes stop sign-in for this format. In the first, no listed model works and a test request failed for a reason affecting the whole account, such as a 401 status, a budget limit or a server error. In the second, the `GET /v1/models` call failed outright, and the user has no opportunity to enter a model ID.